The Claude Android widget sits on the Android home screen and gives quick access to core Claude features. With a single tap on it, a user can start a new chat, capture an image, or use voice dictation. It is available on Android 8.0 Oreo and above, and every interaction started through it counts toward the user's usage limit.